Requiring your organization is the minimum subject check that the README of the Claude Tag gateway sample (anthropics/claude-tag-wif-gateway-sample) calls for when exact agent subjects cannot be pinned. It can be done in two ways. The first demands the organization's prefix on the token's `sub` claim, through the opt-in `organization_principals` entry in `config.yaml`. The second checks the `iss` claim together with the `tenant` claim, which holds the organization ID. The sample does not implement the `tenant` check.